A customer-support platform routes its agent's events through a typed parser that rejects unknown values. The team wants the agent to keep several lookups going at once and fears the parser needs new cases first.

Async tools in Claude Managed Agents (beta, header `managed-agents-2026-04-01`) let the agent make tool calls from scripts, and they bring no extra thread status, stop reason, or event type. The parser's existing cases, including `running`, `requires_action`, and `end_turn`, still cover them.

The timing logic is the part to review, because a thread's status changes at different points. A thread stays `running` while a script computes or the server runs a call. If the agent has handed work to subagent threads, the session goes idle only when not one thread is `running`.